"Discovering and exploiting vulnerabilities in critical, real-world software with Claude" is an Anthropic article dated October 27, 2026. In it, Anthropic reported that over the previous few months it had used an unreleased, internal research model to find critical vulnerabilities in some of the world's most widely used software, such as browsers and operating systems. The article shared details of five attack chains, which led to remote code execution and other critical impacts with little to no user interaction.